# Keep-Alive Management in the Zoom Plugin's RTMS Bot Example

A keep-alive is a periodic ping that the other end of a WebSocket answers with a pong. In the Zoom plugin's example bot for RTMS (Real-Time Media Streams), found in `anthropics/knowledge-work-plugins`, keep-alive management is Step 5. It follows the signaling WebSocket in Step 3 and the media WebSocket in Step 4, both of which come after the webhook. The code relies on the `ws` package through `const WebSocket = require('ws')`.

The keep-alive is attached to the media socket. `connectMediaWithRetry(mediaUrl, signalingWs)` makes up to `connection_max_attempts` tries, pausing `connection_retry_delay_ms` between them as the signaling code does, and throws if none succeeds. After `connectMediaSocket(mediaUrl)` does succeed, it runs `subscribeToStreams(ws)` and then `setupKeepAlive(ws)`.

Two timers run inside `setupKeepAlive`. The first sends the pings at an interval of `config.keepalive_interval_ms`, and only while the socket is open:

```javascript
keepAliveInterval = setInterval(() => {
    if (ws.readyState === WebSocket.OPEN) {
        ws.ping();
    }
}, config.keepalive_interval_ms);
```

A `pong` handler sets `lastPongReceived` to the current time whenever a reply arrives. The second timer reads that value once every 1000 ms:

```javascript
timeoutCheck = setInterval(() => {
    const timeSinceLastPong = Date.now() - lastPongReceived;

    if (timeSinceLastPong > config.keepalive_timeout_ms) {
        clearInterval(keepAliveInterval);
        clearInterval(timeoutCheck);
        ws.close(1000, 'Keep-alive timeout');
    }
}, 1000);
```

If the time since the last pong grows beyond `config.keepalive_timeout_ms`, the check stops both timers and closes the socket with code 1000 and the reason `'Keep-alive timeout'`. A handler for the socket's `close` event clears the same two intervals, so they also stop when the connection ends for another reason.